**Questions and answers about using Meridian data in Claude**

*How does Meridian data reach Claude?*
The Claude marketplace listing for the Meridian AI plugin says the data is accessed directly from Claude, "without spreadsheet exports or copy/pasting context."

*Which records can a user ask about?*
Deal history, IC decisions, relationships, documents and reports are the five areas that the listing names as open to queries.

*Do a firm's security and privacy settings change?*
The listing says they do not. It states that the firm's data security and its granular privacy settings remain intact.

*How many tools come with the plugin?*
There are 13, listed in this order:

```
get_report_data
list_filter_attributes
search_companies
search_deals
search_document_content
search_documents
search_emails
search_interactions
search_meetings
search_notes
search_people
search_reports
whoami
```

*Are they all search tools?*
Ten of them are. Those ten cover people, companies and deals; emails, meetings, notes and interactions; and documents, document content and reports. The other three are not search tools: `whoami`, `list_filter_attributes` and `get_report_data`.

*Does each named query area have a tool of the same name?*
Some do. Deals, documents and reports appear in tool names such as `search_deals`, `search_documents` and `search_reports`. IC decisions and relationships are named in the plugin's description as things to query, but no tool among the 13 carries either term in its name.